AI Fluency for Scientists (beta), a Claude Academy course, is aimed at working scientists in the life sciences. Its audience covers three kinds of work: bench, computational and clinical. Learners do not need any AI experience before they start, so someone who has never worked with an AI tool is within the intended audience.